**Putting a Cowork session's events in order**

Within one `session.id`, a Cowork event's counter can drop or repeat, which breaks any sort that relies on the counter alone. It resets whenever the session stops and resumes, such as after an idle task or a Claude Desktop restart, while the session identifier stays the same. The reliable order for OpenTelemetry events in Cowork monitoring (Team and Enterprise plans) sorts first on `event.timestamp`, then breaks ties between equal timestamps with that counter, `event.sequence`.